# Decision Guide: Choosing a Prompt Cache Duration on the Claude API

Prompt caching bills an already-cached request prefix at the model's cache-read rate. It was the biggest single saving on all the models and benchmarks Anthropic measured, reducing agent-loop cost several-fold when hit rates were high. Because that result depends on hits, the cache's time to live (TTL) has to suit the pauses in your traffic.

**Measure first.** Record the time from the start of one request to the start of the next. Start-to-start is the right interval because the time spent generating a response counts against the TTL. Study the distribution of these gaps, since an average conceals the difference between rapid tool turns and long human pauses.

**Then choose among three options:**

| Option | Cost | Consider it when |
|---|---|---|
| Default duration | Writes at 1.25x base input price | A longer duration would prevent few misses, or gaps run longer than an hour |
| 1-hour duration | Writes at 2x base input price | The loop waits on people between turns |
| Default duration with a keep-alive request using `max_tokens: 0` | Extra requests during pauses | Pauses are well short of an hour |

**Conditions to keep in mind.** The 1-hour duration earns back its higher write price only through the cache misses it prevents. For gaps beyond an hour it is more expensive than the default. The `max_tokens: 0` keep-alive can undercut the 1-hour duration on shorter pauses, and its advantage grows on models whose cache reads are cheapest. Read rates vary by model, so take the read rate for your model, and confirm both write multipliers, on the current Pricing page before calculating savings.